Kwabena Naidoo, a recruiter, typed "explain Bayesian reasoning" into Claude and deleted it, sensing it would bring back another generic overview. He wants Claude to find his specific misunderstanding.

A prompt for this kind of diagnosis in Claude does three jobs. It names the precise step where understanding collapses, it states what a good explanation would let him do afterward, and it comes with the data a practice workbook will be built from. Kwabena might write: "I can calculate odds, but I lose track when someone says a 99% accurate test doesn't mean a 99% chance of being sick. A good explanation is one I could redo with different numbers on my own, so check my reasoning as we go. Build a workbook from the attached export." He then attaches his hiring pipeline export.